# Design note: the elicitation interface in an MCP client

This note covers what a Model Context Protocol (MCP) client shows the user when a server sends an `elicitation/create` request under protocol version `2026-07-28`. Elicitation is how a server asks the user for information during a request, either through a form (form mode) or through a URL that the user opens (URL mode).

**Context.** The interface makes three things clear: which server is asking, why it needs the information, and how it will use it. The two parts of the request divide the work. The message states the purpose, and the schema supplies structure and validation.

**Outcomes.** The user has three choices, each mapped to its own action.

| What the user does | Action |
|---|---|
| Supplies the information through controls such as text fields, dropdowns or checkboxes | `accept` |
| Explicitly refuses to supply it | `decline` |
| Dismisses the request without making a choice | `cancel` |

An explicit refusal and a dismissal are different outcomes, so the interface reports them separately.

**Before a form is sent.** The client checks the answers against the schema that the server provided, and only then returns them. A field restricted to `"sea view"`, `"city view"` or `"garden view"` is checked against those three values. The user also gets the chance to review the form data before it is sent, and the client raises a warning when a request looks suspicious.

**URL mode.** The client displays the URL in full and opens it only after the user gives explicit consent. It never fetches the URL automatically.